An agent or coding assistant built on Claude Opus 4.7 that sends no effort value runs at `high`, one level below the recommended start for that kind of work. The same is true on Claude Opus 4.8. Reaching the recommended level, `xhigh`, takes an explicit value, which then replaces the API default; a large `max_tokens` should accompany it. Messages API requests carry the value in `output_config.effort`, the setting for how many tokens Claude spends:

```json
"model": "claude-opus-4-7",
"output_config": {"effort": "xhigh"}
```